A small team has just had its new Model Context Protocol (MCP) group approved. Its organizer, Ikenna, opens a checklist: somewhere to keep files and code, the right people with the right permissions, an email address and a way to hold meetings. He is about to assemble each piece by hand.

The MCP Infrastructure Working Group covers this work. Group setup is in its scope, meaning repositories, permissions, email, meetings and other resources for approved MCP groups. The word "approved" is the condition, and Ikenna's group meets it. The Infrastructure Working Group's scope also includes GitHub administration: creating and configuring repositories, managing teams and access, and automating common administrative tasks. Ikenna can bring his checklist to the Infrastructure Working Group discussion on MCP's Discord, where the group's coordination starts.